Choosing the scopes is the first step in creating an Enterprise Admin API key for a Claude Enterprise organization, ahead of opening the API settings in claude.ai. The step consists of writing down every scope that your program needs. It comes first because the selection can't be extended afterward: once the key exists, no scope can be added to it. The Enterprise Admin API key scopes page explains what each scope allows.